Qonto's AI agent project started in November 2025, and its first agent was released six weeks later with several thousand beta customers, according to Anthropic's case study. The agents were built into the Qonto app to take over repetitive financial admin. Sophie Cornay, Business Unit Manager of Qonto's AI Lab, credited that speed partly to Qonto's legal, risk and security teams co-building the solution.